Which upload is the PDF called `report.pdf`, and how large is it? A listing from the Claude Files API answers both questions, since every listed file object carries its name, its identifier and its size in bytes. In TypeScript, with SDK 0.119.0 or later and no beta header:

```typescript
for await (const f of client.files.list()) {
  if (f.filename === "report.pdf") {
    console.log(`${f.id} is ${f.size_bytes} bytes`);
  }
}
```

The name is in `filename`, the identifier in `id` and the size in `size_bytes`, all yielded by `client.files.list()`. Note that Amazon Bedrock and Google Vertex AI don't provide the Files API.